Two teams share one client application. Jonas's team owns the tool picker, and Mei's team owns the document viewer. Each wants its own feed of server changes that it can start and stop without touching the other team's code.

The Model Context Protocol (MCP), version 2026-07-28, allows this: a client MAY have multiple `subscriptions/listen` subscriptions active at the same time, for example one for tools-list changes and another for resource updates. Each subscription is identified by the JSON-RPC request ID of its own `subscriptions/listen` request.

Jonas's module sends a request with `"id": 1` and `toolsListChanged` set to `true`. Mei's module sends one with `"id": 2` and her document URIs in `resourceSubscriptions`. Every notification carries its subscription's ID in `_meta` under `io.modelcontextprotocol/subscriptionId`, so the client demultiplexes them, routing `1` to the picker and `2` to the viewer.